After an acquisition, an IT administrator needs to bring the new company's Slack workspace under Claude and give visiting contractors the full experience in shared channels. He was delegated most of the administration months ago, yet both controls are out of his reach.

He is a Claude Tag admin on Enterprise, and some controls for Claude Tag (Claude working in Slack) stay Owner-only even there. They are the switch at the top of the Claude Tag page that turns it on or off for the whole organization, `Allow direct messages`, `Who can tag Claude`, pairing or disconnecting workspaces, channel name rules and the bundles on them, `Channels Claude can search`, and setting guests to `Full access` or `Inherit`.

An Owner has to pair the workspace and choose `Full access`. For guests, the administrator can himself pick only `Restrict` or `Channel only`.